On a two-person research software team, Helen is often the only one around to sign off on her partner's changes. She asks whether an AI reviewer could give the formal sign-off so that merges don't wait for her.

Claude Code Action does not fill that role. Its documentation states that Claude cannot submit formal GitHub PR reviews and that, for security reasons, Claude cannot approve pull requests. What Claude can do is analyze the changes in a pull request and provide detailed feedback, delivered in the single comment that it updates as it works. Helen can use that feedback to prepare for her own review, but the formal review and the approval on GitHub have to come from somewhere other than Claude.